Short on time, the office manager who handles IT for a small design shop approved MCP servers in Claude Code by writing down what they were called:

```json
{
  "allowedMcpServers": [
    { "serverName": "github" }
  ]
}
```

She believed this admitted one specific server. A name-only `allowedMcpServers` list is looser than that. It allows an HTTP server named `github`, and it also allows a stdio (local) server named `github` running any command, because the list places no restriction on commands. A server with another name, such as `other`, is blocked unless it skips the allowlist check.

To tie approval to what actually runs, she lists each local server with a `serverCommand` entry and each remote one with a `serverUrl` entry. After that, names stop counting for those server types, and a server must match the command or URL itself.